**We turned on the "always start on the default" switch, yet my old project still opens chats on a different Claude model. Is that a bug?**

That's expected. Projects keep their own model selection: Claude remembers the model each user last picked in each project, and the Enterprise setting "Always start with the default model and effort level" doesn't override that choice in existing chat projects.

With the setting on, projects behave like this:

- An existing chat project starts on the model you last selected in that project.
- A new project starts on the default model.
- A new Cowork task in a project starts on the default model.